Forty parallel workers were the plan for a textile mill's migration, which adds 500 fabric lines as label choices and then applies labels to 1,200 Claude projects. Other admin scripts run in the same organization overnight.

The developer should do the arithmetic first. With project tags in the Admin API (beta, header `ce-project-tags-2026-10-09`), each request names one project or adds one value. The fabric lines take 500 calls to `POST /project_tag_keys/{project_tag_key_id}/values`, and the projects take 1,200 calls to `POST /projects/{claude_project_id}/tags`, for at least 1,700 requests.

All of them count toward the organization's Admin API rate limit, so a bulk job has to allow for it. Pacing the workers, and setting all of a project's tags in one request, keeps the count and the request rate down.